**With `MessageCreateParams` I write `Model = Model.ClaudeOpus5_6`. Do I hand that same constant to `AsIChatClient`?**

The form to use there is the model ID as a string. In the Anthropic C# SDK, `AsIChatClient` exposes an `AnthropicClient` through `IChatClient`, the interface from the `Microsoft.Extensions.AI.Abstractions` library, and the call is written with an ID such as `"claude-opus-5-6"`. The pipeline continues with `AsBuilder()`, `UseFunctionInvocation()` and `Build()`:

```csharp
using Anthropic;
using Microsoft.Extensions.AI;

AnthropicClient client = new();

IChatClient chatClient = client.AsIChatClient("claude-opus-5-6")
    .AsBuilder()
    .UseFunctionInvocation()
    .Build();
```

Two namespaces appear at the top, `Anthropic` and `Microsoft.Extensions.AI`. The parameterless `new()` configures the client from the `ANTHROPIC_API_KEY`, `ANTHROPIC_AUTH_TOKEN` and `ANTHROPIC_BASE_URL` environment variables.